**How does Anthropic's Legal plugin handle a residuals clause when it screens an NDA?**

The standard position of its triage-nda skill is to resist residuals clauses, which concern information that individuals retain in memory after having access to confidential material. The skill's stated risk is that a clause drawn too broadly effectively grants a license to use the disclosing party's confidential information for any purpose. If a residuals clause is required, the skill sets three limits. First, it covers only general ideas, concepts, know-how or techniques retained in the unaided memory of individuals who had authorized access. Second, it explicitly excludes trade secrets and patentable information. Third, it does not grant any IP license.